**Q: Is it risky to replay the exact same request after Claude reports that it couldn't enforce my schema? It has server tools attached.**

Replaying is the recommended move, with one side effect to plan for. The stop reason `schema_enforcement_failed`, which models later than Claude 5.5 can return when structured output doesn't match your JSON schema, doesn't mean that you sent something invalid. The same request can succeed on another attempt.

The side effect concerns those server tools: they might have run during the failed attempt, and they can run again on the resend. You also have to write the resend yourself, because the Claude SDK doesn't retry at this stop reason. Discard the failed response first, without running its tool calls or adding it to the history.